**I've spent years on the receiving end of scanner reports. With Kai, do developers just get a better-prioritized list of bugs to go and work out themselves?**

Not according to Damiano Bolzoni, co-founder and CTO of Kai, the cybersecurity company that runs Claude as the analysis layer of its autonomous defense platform. "Engineers do not receive a vulnerability report and a problem to solve," he said. For application security (AppSec) findings, he explained, engineers get commit-ready fixes, and the dependency analysis has already been completed before those fixes reach them. Bolzoni described what was left for people afterward as "the work that actually requires human judgment." His claim about commit-ready fixes is specific to AppSec findings.